Desert Rose, a theme in the theme-factory skill of Anthropic's anthropics/skills repository, specifies two typefaces in its typography settings. Headers are set in FreeSans Bold, and body text is set in FreeSans. The file `skills/theme-factory/themes/desert-rose.md` lists these two choices alongside the theme's four-color palette of dusty, muted tones.